**Changing `model` on a managed agent: scope and timing**

`model` (C#, Go: `Model`) on the agent definition is the field to update when Claude Managed Agents (beta) should use a newly released Claude model. The change applies from the next session you create, apart from certain cases that keep the old model. Leave `max_tokens`, `thinking` and the conversation history alone, because Managed Agents manages them. A Python update of a retrieved `agent`, which must also resend any model settings you want to keep:

```python
updated_agent = client.beta.agents.update(
    agent.id,
    version=agent.version,
    model={"id": "claude-opus-5-6", "effort": "medium"},
)
```